Where does the name of a new MCP tunnel stack install go in Claude Enterprise if you deploy with Docker Compose or Argo CD? With Compose, a project is named after its directory, so the folder containing `docker-compose.yaml` gets the name, for example `mcp-tunnel-3`. With Argo CD, you assign it to two things, the Application and the namespace of that Application. Use the new name only for the new install, in place of `mcp-tunnel`.